The Palmate connector is one of the components included in the Palmate plugin for Claude, and it shares the plugin's name. It connects to `api.palmate.ai`. The plugin that contains it appears in the Claude marketplace, where it is described as a way to use Palmate from Claude for chatbot projects, conversations, statistics, WhatsApp templates and campaigns, and change requests.